# Upgrade notes: built-in browser behavior by Claude Desktop 3P version

Three versions of Claude Desktop on third-party (3P) mark changes in what the built-in browser stores and in how Claude's actions on a site are reviewed.

## 20.3155.0 or later: visited addresses
The app stores visited addresses on the device, encrypted, while **Keep cookies** in the pane's menu is **Shared**. The address box in **Code** then suggests pages from the last 30 days. If `codeSessionRetentionDays` is shorter than that, the addresses are deleted after the shorter period. A HIPAA-ready organization on the Enterprise Admin Console keeps no addresses.

## 20.10192.0 or later: the cookie default
Before this version, every user's default is **Until quit**, which clears the sign-ins and cookies of Code sessions when the app quits. From this version, the default is **Shared**, although HIPAA-ready organizations on the Enterprise Admin Console still default to **Until quit**. Users can select **Until quit** themselves, or **Per session**, which gives each Code session its own sign-ins and cookies.

## 20.24353.0 or later: bypass permissions mode
Where **Auto mode** is available, a safety classifier reviews clicks, drags, typing, and similar actions on a site, and it can block them. Bypass permissions mode in these versions drops that review. The app doesn't substitute a request for the user's approval, even where Auto mode is turned off. Staying on an earlier version only delays the change, because those versions stop reviewing such actions when Claude Code's built-in safety check ends. Administrators remove bypass permissions mode by setting `disableBypassPermissionsMode` to `true`.